**How to manage credentials on a Claude Tag bundle with the Anthropic Go SDK**

These steps use the beta service `client.Beta.Organization.ClaudeTag.Bundles.Credentials` in anthropic-sdk-go. A Claude Tag bundle is an organization resource identified by a bundle ID, and credentials are one of its sub-resources. The params variables below stand for structs that your code has already filled in.

1. Create a credential. `New` takes the bundle's ID and an `anthropic.BetaOrganizationClaudeTagBundleCredentialNewParams`, sends POST `/v1/organizations/claude_tag/bundles/{bundle_id}/credentials`, and returns `*anthropic.BetaClaudeTagBundleCredential`.

```go
cred, err := client.Beta.Organization.ClaudeTag.Bundles.Credentials.New(ctx, bundleID, newParams)
```

2. List the bundle's credentials. `List` also takes `bundleID`, sends GET to the same `/credentials` path, and returns `*pagination.PageCursor[anthropic.BetaClaudeTagBundleCredential]`. The `List` methods of the bundle's `Domains` and `Targets` follow this pattern on `/domains` and `/targets`, with pages of `anthropic.BetaClaudeTagBundleDomain` and `anthropic.BetaClaudeTagBundleTargetUnion`.

```go
page, err := client.Beta.Organization.ClaudeTag.Bundles.Credentials.List(ctx, bundleID, listParams)
```

3. Work with one credential. `Get`, `Update` and `Delete` call GET, POST and DELETE on `/v1/organizations/claude_tag/bundles/{bundle_id}/credentials/{credential_id}`.

```go
got, err := client.Beta.Organization.ClaudeTag.Bundles.Credentials.Get(ctx, credentialID, getParams)
updated, err := client.Beta.Organization.ClaudeTag.Bundles.Credentials.Update(ctx, credentialID, updateParams)
deleted, err := client.Beta.Organization.ClaudeTag.Bundles.Credentials.Delete(ctx, credentialID, deleteParams)
```

`got` and `updated` are `*anthropic.BetaClaudeTagBundleCredential`, whereas `deleted` is `*anthropic.BetaClaudeTagDeletedBundleCredential`.

Watch the string argument as you move from step 2 to step 3. It changes from `bundleID` to `credentialID`. The single-credential methods accept only that ID and a params struct after `ctx`, although their URL also contains `{bundle_id}`. `Domains` and `Targets` make the same switch, to `domainID` and `targetID`.